The amendment-history skill, in the commercial-legal plugin of Anthropic's claude-for-legal repository, is described as "purely historical." It reports how a contract changed across its base agreement and amendments, and it does not draft new amendments. Nor does it compare the contract against the playbook kept in `~/.claude/plugins/config/claude-for-legal/commercial-legal/CLAUDE.md`, because that comparison is the job of the vendor-agreement-review skill.